`allow` and `deny` sit at opposite ends of the `evaluated_permission` field on a Claude Managed Agents (beta) custom tool call. With `allow`, the application has two jobs: run the tool and send the result back. With `deny`, the application skips the call, and the agent receives a tool result saying the call was denied. The third value, `ask`, lies between them and requires an approval or denial from your application before anything runs. An allowed call that closed before you ran it, such as after an interrupt, is still skipped.